The help desk bot at a university library sends Claude, through Vertex AI, several pages of lending policy as its system prompt, the instructions supplied with every request. The administrator who maintains the Python code passes these instructions as a plain string and can't find anywhere to flag them for reuse.

Prompt caching is the feature to use, and it needs a different shape for the `system` parameter: a list containing a text block, with the cache control field inside that block.

```python
if system:
    params["system"] = [
        {
            "type": "text",
            "text": system,
            "cache_control": {"type": "ephemeral"}
        }
    ]
```

In this code `system` is the policy text and `params` holds the request parameters. The first request writes the prompt to the cache, unless the content up to that point is under the minimum length. Later requests with identical text read it back.